# How to Edit and Relaunch a Workflow Run in Claude Code

These steps apply to a Claude Code dynamic workflow, a JavaScript script that coordinates subagents in the background, when you want to change a run's script and keep the results it has already produced.

1. **Find the script.** Ask Claude for its path, which Claude receives when the run starts. Claude Code saves the script under the session's directory in `~/.claude/projects/` unless Claude launched the run from an existing script file's path.

2. **Read it before changing it.** The file shows the orchestration Claude wrote, and a diff against a previous run's script shows what changed between runs.

3. **Place your edit with the replay order in mind.** On relaunch, Claude Code replays agents in the order they start, and completed agents hand back saved results. The first agent whose prompt no longer matches the earlier run executes again, along with all agents after it, completed or not. A prompt can differ because you edited the script or because an earlier agent returned something different. An edit to the last agent's prompt therefore preserves more saved results than an edit to the first agent's.

4. **Check that the session can read the file.** Claude starts a workflow only from a script file the session already has permission to read. For a script kept outside your working directory, add its directory with `/add-dir` or a Read allow rule beforehand.

5. **Wait for the agents to exit.** Claude Code refuses to resume a run until they have.

6. **Ask Claude to relaunch from the edited version.**

No edit is needed to continue a paused, stopped, or failed run as it was. Open the run in `/workflows` and press `p`. When the footer of the progress view doesn't list `p`, ask Claude to relaunch the workflow with the same script.